Zoom's CRM-Sample app mixed two kinds of data, according to the review in the Zoom plugin for Claude. Some screens contained hardcoded demo records alongside live API calls. The finding is one of four contradictions and drift issues listed in `crm-sample-validation.md`, a reference in the phone skill of this partner-built plugin from the anthropics/knowledge-work-plugins repository.